**In an evaluator-optimizer loop, the evaluator just returns pass or fail, right?**

No, it does more than that. In the evaluator-optimizer pattern from Anthropic's "Building Effective AI Agents" guide, two AI systems form a structured feedback loop. The generator creates the initial response and incorporates feedback to make successive improvements. The evaluator assesses that content against predefined criteria and provides actionable guidance for the next round. The guide compares the arrangement to collaboration between a writer and an editor, where specific suggestions are worked into revised drafts, and a bare verdict would give the generator no such suggestions to use.